A developer adding a slash command to a Zoom Team Chat bot needs to know where the command is defined and what happens when someone uses it. For the Chatbot API, the definition lives on the Zoom Marketplace app, and the command sets off a webhook event. That explanation comes from the slash-commands example of the team-chat skill in the Zoom plugin, a partner-built Claude plugin in the GitHub repository `anthropics/knowledge-work-plugins`.